**Editing without deploying: the first stage of an MCP tunnel correction**

In Claude Enterprise, an MCP tunnel install learns its tunnel domain and tunnel ID through the setup component, which saves both the first time it runs. Setup has no way to check the domain. A wrong domain or ID is therefore repaired through a sequence of steps taken in order, and the first stage changes configuration without releasing it.

Correct values come from the tunnel's page. An Owner, a term covering both the Owner and Primary Owner roles, reaches it through **Organization settings > Tunnels** in claude.ai (https://claude.ai/admin-settings/tunnels). The same page shows whether the tunnel belongs to the research preview: it does if there is a **Beta** badge or **Beta token**, or if no **Connect tokens** section appears. Such a tunnel can use this correction only on release 3.0.0 or later. On an earlier release, the operator upgrades from research preview or contacts their Anthropic account team.

Where the values live depends on the install type:

| Install | Domain | ID | Location |
|---|---|---|---|
| Helm | `tunnel.domain` | `tunnel.id` | Your values |
| Docker Compose | `TUNNEL_DOMAIN` | `TUNNEL_ID` | The first host's `.env` |

Each wrong value is replaced with what the Owner reads on the correct tunnel's page, and the edit stays undeployed for now.

Argo CD needs preparation to honor that rule, since its automated sync deploys every edit at once. The operator turns automated sync off before changing anything, writes down the current `setup.skip` value, and sets `setup.skip` to `false`.